**Q: How does the Zoom plugin's co-browsing example keep the agent from seeing certain form inputs?**

It pairs a Zoom Cobrowse SDK setting with a CSS class. In the customer support co-browsing guide of the Zoom plugin (anthropics/knowledge-work-plugins), the settings passed to `ZoomCobrowseSDK.init` include `piiMask`, with `maskType` set to `"custom_input"` and `maskCssSelectors` set to `".pii-mask"`:

```javascript
piiMask: {
  maskType: "custom_input",
  maskCssSelectors: ".pii-mask"  // Hide sensitive fields from agent
}
```

The guide's example form then puts the `pii-mask` class on the SSN and account number inputs, while the name and email inputs have no such class:

```html
<input name="name" placeholder="Full Name">
<input name="email" placeholder="Email">
<input name="ssn" class="pii-mask" placeholder="SSN">
<input name="account" class="pii-mask" placeholder="Account Number">
```